**Q: What stops a commerce-agents reference agent from adding a made-up product id to a cart?**

Writes in anthropics/commerce-agents are gated on provenance, meaning the id must be one the session has recorded. A cart write accepts only ids in `ShoppingSessionState.seen_products`, which the session's catalog and order reads fill (`check_provenance` and `remember_order_items` in `shopping_agent/gates.py`). Update and remove have one allowance: they also accept a line that is already in the cart.

The merchant agent works similarly in `merchant_agent/gates.py`. Staging accepts only ids in `seen_listings` and `read_listings`, while apply and discard accept only ids in `seen_changes`.